**`agent_toolset_20260401` and its default tools**

`agent_toolset_20260401` is the built-in agent toolset of Claude Managed Agents (beta). By default it enables all eight tools. `bash` runs any command, including requests to allowed hosts. `write` and `edit` change files in the sandbox, while `read`, `glob` and `grep` read them. `web_fetch` and `web_search` return pages and search results from the web through Anthropic's servers. To shrink the set, set `default_config.enabled` to `false` and enable the needed tools one by one in `configs`, as in this Python entry:

```python
{
    "type": "agent_toolset_20260401",
    "default_config": {"enabled": False},
    "configs": [{"name": "read", "enabled": True}],
}
```